**Q: My function finished its work. Where does the return value go?**

I'm new to Claude Managed Agents and use the TypeScript SDK. The agent called my `run_tests` custom tool and my code ran the suite. With no callback to return from, how does the agent learn the outcome?

**A:** The outcome travels back as an event that you send to the session. Its type is `user.custom_tool_result`, and it goes through the same `client.beta.sessions.events.send` method that carries user messages:

```typescript
await client.beta.sessions.events.send(session.id, {
  events: [
    {
      type: "user.custom_tool_result",
      custom_tool_use_id: "sevt_abc123",
      content: [{ type: "text", text: "All 42 tests passed." }],
    },
  ],
});
```

The first argument is the session ID. Replace `"sevt_abc123"` with the `id` of the `agent.custom_tool_use` event that requested the call, and put your function's output in the text block.